A developer of a film-subtitling tool writes a quick smoke test for a studio that has just set up its own storage bucket. The script points at the studio's dedicated workspace but says nothing about which customer it is for. "It's only a test," the pull request notes.

The test needs the customer's identifier too. Under Enterprise Frontier Safeguards (EFS) on Claude Platform, each onboarded customer has a user profile that Anthropic approved, and a workspace linked to that profile. Requests sent for the studio go through the linked workspace and carry the studio's user profile ID. That holds for the test requests, which come before real traffic and confirm that objects reach the bucket, and it holds for every production request afterward.

The developer adds the user profile ID to the smoke test and to all subtitle requests, then asks the studio to check its bucket for new objects.